The dashboard and slides that the Claude app built for Samir's community health agency went over well, but a board member asked which neighborhoods are served best. Samir assumes that he must start again from a blank chat.

He can continue the same conversation, because follow-up prompts refine, expand or explore the visualization suite that Claude has already made. For the board member's question, he can request a demographic breakdown: "Create an additional analysis sheet showing how satisfaction and completion rates vary by participant age group and zip code." If one program deserves closer attention, he can ask for a deep-dive presentation, meaning a deck on that program alone: "Generate a deep-dive PowerPoint specifically for our Mental Health First Aid program." That request can also name content to show, such as quarterly trends and participant testimonial themes.